`contract-review`, `report-builder`/`report-pack` and `grant-rfp-writer` have outputs that the document format preference in Anthropic's Small Business plugin deliberately leaves untouched. The `contract-review` redline DOCX is a lawyer markup format the owner explicitly asks for. The XLSX from `report-builder`/`report-pack` is a working data appendix and not a stylistic choice. For `grant-rfp-writer`, funder portals dictate the submission format. The plugin's `document-format.md` says that applying a personal-taste preference to a file a third party requires in a specific format would be the wrong fix.